**Quick one: a Go CLI that prints Claude's reasoning with a label, then the reply. Must I sort the blocks myself?**

No sorting is needed. When a Claude API response includes thinking, the `anthropic.ThinkingBlock` items come first in `resp.Content` and the final `anthropic.TextBlock` follows, so one pass prints them in the order you want. The Anthropic Go SDK's `AsAny()` lets a type switch tell them apart:

```go
for _, block := range resp.Content {
    switch b := block.AsAny().(type) {
    case anthropic.ThinkingBlock:
        fmt.Println("[thinking]", b.Thinking)
    case anthropic.TextBlock:
        fmt.Println(b.Text)
    }
}
```

There can be more than one thinking block. If the label prints with nothing after it on Fable 5/5.1/5.2, Mythos 5/5.1/5.2, Opus 4.7+ or Sonnet 5+, set `Display: anthropic.ThinkingConfigAdaptiveDisplaySummarized` on the request's `anthropic.ThinkingConfigAdaptiveParam`.